**The Claude Tag API turned down a plugin I tried to put on a Bundle, even though the ID is correct. What governs this?**

Additions are governed by the Claude Tag Bundle rules and limits, which cover which plugins you can add, entry rules, and limits. A Bundle gives Claude tools in Slack, and the beta Claude Tag API (Claude Enterprise only) refuses to add a plugin that doesn't meet the conditions for adding plugins. A correct `plugin_` ID doesn't settle the matter.

For instance, the API can't add some removed plugins back, such as one limited to a group of members. Separately, some organizations can't add plugins: organizations with restricted changes include ones that store data outside the US. Compare your plugin against the Bundle rules and limits before retrying.